**Credentials pasted from a chat or document**

Copying a credential out of a chat message or a document can bring along something you can't see, such as an invisible character or a stray line break. When Claude Code is about to put that value in an HTTP request header, it finds the character and stops before sending. A paste of this kind is the most common reason for the invalid request header value error, whose messages include `Invalid auth token · Fix external auth token`.